An IP allowlist that is switched on but has no active range does not show `ip_allowlist_enabled` as `true`. With code execution turned off, `code_execution_network_egress_enabled` reads `false`, whatever was last saved. A configured SCIM (System for Cross-domain Identity Management) mode appears in `sso_provisioning_mode` only when directory sync is enabled. These results follow from how the Compliance API's effective organization settings endpoint works: it reports what is enforced, which can depart from the stored configuration.